A furniture wholesaler's quoting assistant was due to drop its cron job. The developer argued that push notifications now covered every change to a customer's approval.

For a platform offering Enterprise Frontier Safeguards (EFS) on Claude Platform, the scheduled job should stay. The `user_profile.program_status_updated` webhook event signals possible changes to a customer's EFS status, but five cases send no event:

1. The status moves to `pending` because the platform marks the customer.
2. A user profile without EFS approval is declined.
3. The change happens before the webhook endpoint is registered, or while it is disabled.
4. The last delivery retry for the change fails.
5. The user profile is deleted.

A scheduled check covers these gaps. A customer's current status is in `programs.efs` when their user profile is retrieved with `GET /v1/user_profiles/{id}`.